The `core_data_entities` element of `BUILD_PLAN_TEMPLATE.md`, in the archived anthropics/riv2025-long-horizon-coding-agent-demo repository, defines each entity that the planned application manages. For every entity it asks for field names and types, required vs optional fields, relationships to other entities, default values and validation rules. The template urges authors to be thorough here, because the demo's agent uses these definitions to generate schemas, database access patterns, API handlers and UI forms.